**How to receive Zoom audio and transcripts with the RTMS JavaScript SDK**

These steps follow the zoom-rtms skill from the partner-built Zoom plugin in anthropics/knowledge-work-plugins. Zoom Realtime Media Streams (RTMS) sends live media from meetings, webinars and Video SDK sessions to your backend.

**Step 1: meet the prerequisites.** The JavaScript SDK needs Node.js 20.3.0+, with 24 LTS recommended (the Python SDK needs Python 3.10+). You also need a Zoom General App for meetings and webinars, or a Video SDK App for Video SDK, with the RTMS feature enabled. Add a webhook endpoint for RTMS events and a server that can receive WebSocket streams. If you lack RTMS access, post your use case in the Zoom Developer Forum to request it.

**Step 2: handle start events and join.** Filter webhooks to the three start events, create a client, register handlers and pass the payload to `client.join`.

```javascript
import rtms from "@zoom/rtms";

const RTMS_EVENTS = ["meeting.rtms_started", "webinar.rtms_started", "session.rtms_started"];

rtms.onWebhookEvent(({ event, payload }) => {
  if (!RTMS_EVENTS.includes(event)) return;

  const client = new rtms.Client();

  client.onAudioData((data, timestamp, metadata) => {
    console.log(`Audio from ${metadata.userName}: ${data.length} bytes`);
  });

  client.onTranscriptData((data, timestamp, metadata) => {
    const text = data.toString('utf8');
    console.log(`${metadata.userName}: ${text}`);
  });

  client.onJoinConfirm((reason) => {
    console.log(`Joined session: ${reason}`);
  });

  client.join(payload);
});
```

The SDK opens and manages the WebSocket connections itself. It accepts a payload with `meeting_uuid` or one with `session_id` transparently, so one handler serves all three events.

**Step 3: track active sessions.** The skill warns that RTMS allows only one connection, and that a new connection kicks out the existing one. Keep a record of the sessions your backend has already joined.